**Where in the Claude Console do I point Safety Cases at our S3 bucket?**

*First time configuring Enterprise Frontier Safeguards, and I can't tell which setting I want.*

Look for **Safety Case and Transcript storage** in the Claude Console and select the bucket there, repeating this for each workspace. The bucket you choose is called a Case bucket: it lives in your own cloud account, and Anthropic writes readable Safety Cases and Transcripts to it. Check two things first. Not every Amazon S3 bucket can receive Safety Cases, so confirm that yours qualifies before selecting it. Safety Case files also arrive only for a workspace that has a safety data bucket, which is selected under the separate **Sealed Safety Data storage** setting. Enterprise Frontier Safeguards is in beta.